**`Agent` output with `status: "async_launched"` (Python Agent SDK)**

`"async_launched"` is the status that Claude Code's `Agent` tool returns for a background task. The Python Agent SDK exposes this shape:

```python
{
    "status": "async_launched",
    "isAsync": bool | None,  # True on background launches
    "agentId": str,
    "description": str,
    "resolvedModel": str | None,
    "modelsUsed": list[str] | None,
    "prompt": str,
    "outputFile": str,
    "canReadOutputFile": bool | None,
}
```

`resolvedModel` is the model in use at the backgrounding transition. `modelsUsed` lists the models used before backgrounding, in order, with consecutive repeats collapsed. Those two behaviors require Claude Code v2.1.212 or later. `outputFile` is the task output file's path, and `canReadOutputFile` says whether it can be read directly.